**I set a request header on our OpenTelemetry destination months ago and forgot the value. Can I fetch it from the API? We're on CMEK, if that matters.**

You can't read it back. On Claude Platform, request header values for an OpenTelemetry destination are write-only and are never returned in API responses.

Your customer-managed encryption key (CMEK) doesn't give you access to it either, because that key doesn't encrypt these settings. OpenTelemetry destination settings, including the name, the endpoint URLs, and the request headers, are encrypted with Anthropic's key. You'll have to recover the value from wherever you originally got it.